**Support reply: a customer asks why its account isn't on EFS yet**

Hello Priya,

Thanks for asking about Enterprise Frontier Safeguards (EFS), the beta feature that sends safety data from Claude requests to a bucket held by us or by a customer. Here is how approval works for our writing assistant on Claude Platform.

Our assistant is what EFS calls a promptable offering: your staff type open-ended prompts and receive open-ended output. We also hold the key and the bucket. With that combination, every customer has to be eligible individually. Holding your own key and bucket wouldn't remove the requirement, because a customer who holds them must be eligible whether or not the offering is promptable.

Two parties are involved. We check your eligibility on our own systems, and if you qualify we mark your user profile as eligible. A user profile is the API record that lets Anthropic tell your requests apart from ours and from our other customers'. The final decision isn't ours: Anthropic approves or declines the profile after we mark it.

If you turn out not to be eligible, we can't provide EFS to you. Your requests would go through a separate workspace where EFS is off, because EFS applies to every request in a workspace that has it on.

You also mentioned that you may start serving Claude to your own clients. Those clients would be customers of our customer, and EFS isn't available to them through us.

Regards,
Platform Support